# Troubleshooting: Python Variables Are Gone in the Next Code Execution Request

**Applies to:** the code execution tool in the beta Claude Messages API (`POST /v1/messages`).

**Symptom.** Code in one request assigns a variable, and code in a later request cannot find it.

**Background.** Carrying Python interpreter state, variable bindings for instance, from request to request is called REPL state persistence. It depends on the tool version and on how the requests are made.

**Check 1: the version in `type`.** Persistence is what `code_execution_20260120` adds on top of `code_execution_20250825`, so a request that still declares the 20250825 version does not have it. `code_execution_20260521` also has REPL state persistence. Change this entry:

```json
{"type": "code_execution_20250825", "name": "code_execution"}
```

to this one, or to its `code_execution_20260521` equivalent:

```json
{"type": "code_execution_20260120", "name": "code_execution"}
```

**Check 2: programmatic tool calling.** REPL state persistence applies with programmatic tool calling. A newer version string does not remove that condition.

**Check 3: the container.** Interpreter state persists across requests that reuse the container. Confirm that the later request runs in the same container as the earlier one.

**What not to look for.** The tool entry has no persistence switch among its listed fields. Every code execution version takes the same optional set: `allowed_callers`, `cache_control`, `defer_loading` (boolean) and `strict` (boolean). The upgrade therefore keeps those fields valid. If the entry was copied from a bash tool definition, delete `input_examples`, which bash accepts and code execution does not list.